Two moments call for checking names in a Zoom Contact Center integration on Android. Ahead of a release, the SDK and API names in use should be validated against the docs or raw docs, because those names can drift by version. Ahead of an upgrade, the release notes should be read again for methods that were renamed or deprecated. Both warnings appear in the Contact Center Android 5-Minute Preflight Runbook, which belongs to the Zoom plugin for Claude.